A business school student preparing a presentation on generative video wants a sense of scale: who uses these tools, and how many models sit behind them? Anthropic's case study on Runway gives her figures for one company. Runway builds foundational AI for how the world creates, and its products serve three groups: creative teams, developers and robotics. According to the case study, more than 70M people use Runway, as do 95% of the Fortune 100. They make video, images and audio with more than 80 leading generative media models, a count that includes Runway's own. There are three ways in: the Runway app, the API and MCP. On her slide, she credits the numbers to Anthropic's Runway case study.